**Troubleshooting: the fallback credit retry worked, but the bill didn't drop**

Fallback credit (beta header `fallback-credit-2026-07-01`) lets a retry on a second Claude model redeem a credit token from a refusal, so previously cached tokens are billed as cache reads. A working credit lowers `cache_creation_input_tokens` in the retry's `usage` and raises `cache_read_input_tokens` by an equal number. If you see no saving, work through these causes.

**The token failed on a best-effort retry.** A best-effort retry is one that still goes through, at the normal price, when its token can't be used. Success of the request therefore tells you nothing about the credit. Read and log `usage.fallback_credit.status.reason`, which gives the cause.

**The retry came too late.** Tokens expire 5 minutes on, and a retry beyond that window pays the cache write price. Look for anything in your pipeline that delays the second request.

**The token was redeemed, but the amount was zero.** This is a legitimate result. One case is a fallback model whose cache already contains the prompt.

**The refusal never had a token.** Only requests sent with the beta produce refusals that carry one. Check the headers of the first request as well as those of the retry.

One question often follows: can the charge be corrected afterward? It cannot. Once a retry has been served at the normal price, no credit is applied to it later. The outcome differs when the API rejects the retry outright, because a rejected retry isn't billed at all.